**One thread limit waits, the other ends the run**

A hardware wholesaler has its agent write spec sheets for a huge parts catalog. The on-call developer wrote a single alarm called "too many workers" and wonders what should trigger it.

The job is a dynamic workflow run in Claude Managed Agents (beta): a run the agent starts for work with many pieces, spread across threads. Its two thread limits have different outcomes.

Reaching 64 threads working at once does not end anything. The run creates no more threads until one finishes. That figure is today's, and the API doesn't promise it.

Exceeding the server's limit on threads over the run's whole life is a failure: the run ends with `result.error.type: "thread_limit_error"`, and this is the value the alarm should watch. The stated limit is 1,000, but a run's thread count might still pass it, so a count above 1,000 is not proof of failure.